**We haven't assigned an owner to one of our policies yet. My understanding is that `/policy-redraft` in the regulatory-legal plugin still drafts the fix anyway. Is that right?**

Yes. When the `## Policy library` config has no owner for the policy, this skill from Anthropic's claude-for-legal repository tells Claude to produce the redraft regardless. The missing owner is raised in the reviewer note, the block of cautions at the top of the memo, with this wording:

"No policy owner is set for [policy] in `## Policy library`. Assign one with `/regulatory-legal:cold-start-interview --redo` so the approval path is routable."

An owner matters because applying the redraft is the policy owner's action.